A freelance developer keeps her plugin in her own repository and wants a marketplace to point at it. She planned to give an `http://` address and no commit, and she wonders whether the marketplace's check will accept that.

Two invariants, the numbered policy rules of the `validate-plugins` GitHub action in `anthropics/claude-plugins-community`, govern this. Invariant I4 requires `source.url` or `source.repo` to take the `owner/repo` form or to match this pattern:

```
^https://[A-Za-z0-9./_-]+$
```

Invariant I5 requires every external source to have a 40-character lowercase hex `sha`. She therefore switches to an `https://` address and adds the full commit SHA. I5 is in the default `warn-invariants` list, `"I1 I3 I5 I8"`, which treats it as WARN instead of ERROR. Plugins named in the `sha-exempt` input may omit `source.sha`, though malformed SHAs still fail.